Lawyers at one company tend to open new software once, stare at a blank window and never come back, and the training lead wants to avoid that outcome. Anthropic's adoption roadmap in "Claude for the legal industry" recommends having champions, the people who lead the pilot, use pre-configured plugins so they get value in the first session. Its reasoning concerns Claude Cowork, Anthropic's desktop application: a lawyer who opens it without knowing what to do or what the desired outcome is will be unlikely to open it again. The guide contrasts that with a lawyer who opens it and types:

```
/nda-triage
```

If that lawyer gets a clean redline in ninety seconds, the guide says, they are more likely to return.